**Skip WebFetch domain check and Disabled built-in tools in the configuration copy**

**Skip WebFetch domain check** turned on and the **Disabled built-in tools** list are two items that Claude Desktop's on-device configuration copy can hold. That copy, kept from Claude Desktop 2.7032.0, is part of the last configuration downloaded from the Enterprise Admin Console. Other lists are left out of it, such as the folders and network hosts the app may use. It also doesn't record whether the Claude and Code tabs are available.